The Claude Code status line, a custom bar produced by a shell script you configure, renders in its own row above the built-in footer badges. The badges stay in place, since the status line does not replace them. There is one side effect to know about: once a custom status line is configured, Claude Code stops showing some footer hints. Examples are `? for shortcuts` and the `hold space to speak` hint for voice dictation.